**Q: In the Zoom plugin's `provisionUserWithMeetingSafe` example, if the cleanup delete fails too, my caller gets the delete error instead of the original one, right?**

No, the caller still gets the original provisioning error. That function, from the Zoom plugin's "User and Meeting Creation Chain" guide in anthropics/knowledge-work-plugins, creates a Zoom user, creates a meeting for that user, and rolls back by deleting the user if the meeting step fails. The `deleteUser` call has its own try/catch, so a failed rollback is only logged as "Rollback failed" and execution continues to `throw error`. This is the outer catch block:

```javascript
} catch (error) {
  // Rollback: Delete user if meeting creation failed
  if (createdUser && error.message.includes('meeting')) {
    console.log(`Rolling back: deleting user ${createdUser.id}`);
    try {
      await deleteUser(createdUser.id, accessToken);
    } catch (deleteError) {
      console.error('Rollback failed:', deleteError.message);
    }
  }
  
  throw error;
}
```